*What did AI cost Section, and did they think it paid off?*

Section reported spending about $20K per year on AI accounts for its 25-person team. That total includes Claude but covers its AI accounts generally, since the company uses multiple models. On the return side, Section reasoned from half the team already getting a 10% productivity gain and estimated savings of $150-200K a year, which it equated to 1-2 headcount. The savings number is Section's own estimate as reported in Anthropic's case study on the company, and it reflects the situation at the time the study was written.